`Claude_pzs8sxrjxfjjc` is the package family name of the Claude Desktop `.msix` package for Windows. The package name is `Claude`, and the publisher display name is Anthropic, PBC. All three values identify both the package from the download site and the offline installer, and they do not change between versions or architectures. Administrators of Claude for Government fleets use the publisher or the package family name in application control rules.